# Code review: adding a saved dynamic workflow to a monorepo

**Change under review.** The author adds a Claude Code dynamic workflow, a JavaScript script that orchestrates subagents, named `release-audit`, along with an allow rule for `claude -p` runs.

```text
repo/
  .claude/workflows/               (exists)
  packages/api/.claude/workflows/  (exists)
```

Proposed allow rule:

```text
Workflow
```

**Comment 1: placement.** The author saved while working in `packages/api/` and expected the file at the root. Claude Code writes a project save to the closest `.claude/workflows/` already present between the working directory and the repository root, so it landed in the package. The root is used as a fallback when no such directory exists yet. From `packages/api/`, both directories load, and if each defines `release-audit`, the package copy runs because it is closer.

**Comment 2: the rule is broader than needed.** `Workflow` approves every workflow in `claude -p` and Agent SDK runs. To approve only this saved one, write:

```text
Workflow(release-audit)
```

**Comment 3: don't share through symlinks.** The description proposes making `.claude/workflows` in other repositories a link to this one. Saves there would fail: for the project location, Claude Code shows an error if `.claude`, `.claude/workflows`, or the target file is a symlink. Only the personal location is more lenient, rejecting just a symlinked target file, which keeps a dotfiles-managed `~/.claude` usable.

**Comment 4: use a plugin across repositories.** Place the script in `workflows/` at the plugin root, or point the `workflows` manifest field at another location. Callers then use the namespaced command. For a plugin named `acme-tools` and a `meta.name` of `release-audit`:

```text
/acme-tools:release-audit
```